An unsigned image that you must keep current yourself is what you get by adding a forward proxy's certificate authority (CA) to a Claude Enterprise MCP tunnel image: Anthropic's signature covers only the published ones. The build starts from a published image pinned to a digest that you verified, `<client-digest>` for `images/tunnel-client` or `<gateway-digest>` for `images/tunnel-gateway`. That reference reaches the Dockerfile's `FROM` line as the `IMAGE` build argument.

```bash
docker build --platform linux/amd64 --build-arg IMAGE=us-docker.pkg.dev/anthropic-public-registry/images/tunnel-client@<client-digest> \
  -t registry.example.corp/tunnel-client:<chart-version>-1 .
```